**What does `/v1/organizations/me` return on the Claude Admin API, and what's the Python call?**

It returns the organization that your credential belongs to. The Python SDK method is `client.organization.retrieve()`:

```python
client = anthropic.Anthropic()

organization = client.organization.retrieve()

print(f"id: {organization.id}")
print(f"name: {organization.name}")
```

The response carries three fields, `id`, `type` and `name`:

```json
{
  "id": "12345678-1234-5678-1234-567812345678",
  "type": "organization",
  "name": "Organization Name"
}
```

You pass no organization ID, since the credential determines the answer. The call works with an Admin API key or an `org:admin` access token, and it's available to Claude Console and Claude Enterprise organizations alike. The `type` value is `"organization"`.